Executives, engineering, and customers are the three audiences for which the Product Management plugin can tailor a stakeholder update, according to its listing in the Claude marketplace on claude.com. A product manager who needs one update for executives and another for engineering uses the same command for both. That command is `/stakeholder-update`.